# Postmortem: Two 403 Responses During a Compliance API Rollout

**Summary.** A shell job that reads the Claude Compliance API directory failed twice with 403 Forbidden, each time for a different reason.

**First failure.** The job's opening call was List organizations, which returns every organization the key covers (Claude Console organizations as well as claude.ai ones) in ascending `created_at` order:

```bash
curl --fail-with-body -sS \
  "https://api.anthropic.com/v1/compliance/organizations" \
  -H "x-api-key: $ANTHROPIC_COMPLIANCE_ACCESS_KEY" \
  -H "anthropic-version: 2026-10-21"
```

Both headers were present, but the variable held an Admin API key (`sk-ant-admin01-...`). The directory endpoints reject that key type and accept only a Compliance Access Key (`sk-ant-api01-...`). The team created one in claude.ai. A parent organization enrolled in Centralized Management would have used admin.claude.com.

**Second failure.** Organizations now listed correctly, each with `uuid`, `name`, `created_at`, and `organization_type`. The next call returned 403:

```bash
curl --fail-with-body -sS -G \
  "https://api.anthropic.com/v1/compliance/organizations/91012d09-e48b-438e-a489-1bebfd8fa6f9/users" \
  -H "x-api-key: $ANTHROPIC_COMPLIANCE_ACCESS_KEY" \
  -H "anthropic-version: 2026-10-21" \
  --data-urlencode "limit=500"
```

The new key had only `read:compliance_org_data`. List organization users needs `read:compliance_user_data`, the scope that also governs the user-preference and group-member endpoints.

**Resolution.** A Compliance Access Key created with both scopes ran the job to completion. The users call returned the organization's active members, earliest join date first, each with `id`, `full_name`, `email`, `organization_role`, and `created_at`.

**Follow-up.** The job now checks the key prefix before sending anything, and its setup instructions ask for both scopes on any key used for directory enumeration.